Three permissions recur in the example jobs that let Claude review pull requests on GitHub:

```yaml
permissions:
  contents: read
  pull-requests: write
  id-token: write
```

Those jobs use the `ubuntu-latest` runner and have two steps. The first is `actions/checkout@v6` with `fetch-depth: 1`. The second is `anthropics/claude-code-action@v1`, which receives `anthropic_api_key: ${{ secrets.ANTHROPIC_API_KEY }}`, a `prompt` and `claude_args`. This layout is common to the basic, progress-tracking and path-filtered review examples in `docs/solutions.md` of the anthropics/claude-code-action repository.